**Can the hosts be written down before the run?**

That question settles the network policy of a Claude Managed Agents environment. If the destinations are known, as with a job that reads two specific sites, go with `limited` and allow just those needs. If the agent has to reach hosts that nobody can name ahead of time, `unrestricted` is the fitting value. Leaving the choice to the API default is the thing to avoid, so always state `networking` explicitly.